The beta client of the Anthropic Python SDK streams thinking titles, the short status lines that the Claude Messages API sends while Claude thinks. The `betas` argument carries the required beta, and `display` is set to `"titles"`. Events of type `"thinking"` hold titles, and events of type `"text"` hold the reply. This example uses Claude Opus 5.6.

```python
client = anthropic.Anthropic()

with client.beta.messages.stream(
    model="claude-opus-5-6",
    max_tokens=16000,
    betas=["thinking-display-titles-2026-12-01"],
    thinking={"type": "adaptive", "display": "titles"},
    messages=[{"role": "user", "content": "Plan a cache rollout in five steps."}],
) as stream:
    for event in stream:
        match event.type:
            case "thinking":
                print(event.thinking, end="", flush=True)
            case "text":
                print(event.text, end="", flush=True)
```